**When QC parameters need another pass**

A particular experiment or tissue type may call for quality control (QC) parameters other than those first tried on a single-cell RNA-seq dataset. In that case the advice is to adjust the parameters and iterate. The recommendation is conditional, worded "Iterate if needed", and it is the last of five best practices in single-cell-rna-qc, a skill included in the bio-research plugin of Anthropic's knowledge-work-plugins repository on GitHub.